**I'm new to Light and have some out-of-pocket costs to claim back. Could Claude help me with that?**

It can, through the Light connector in the Claude marketplace. A connector is an integration that lets Claude work with your data in another product, here the finance platform Light. According to the Light listing, after connecting you can ask Claude to draft expenses and submit them for reimbursement. The connector's tool list has three entries on this subject: `get_draft_expenses`, `get_reimbursement_profile` and `get_reimbursement_status`. You could, for example, ask Claude to draft an expense for a train ticket and submit it. Whatever Claude does through the Light connector is scoped to your account and your permissions.